One support ticket might report a network connectivity problem and ask about an invoice as well. A classifier built on Claude might struggle to tell which of the two matters most. Stating in the prompt which intents take precedence helps Claude rank what it finds and settle on the primary concern. This remedy targets the edge case where multiple issues cause issue prioritization confusion.